To connect findings with possible actions, a research report can place each Insight (what was learned) beside an Opportunity (what could be done) and score the pair High/Med/Low for Impact and again for Effort. To describe user groups, it can list each Segment with its Characteristics, its Needs and its Size as a rough percentage. These are the "Insights → Opportunities" and User Segments tables in the report that the `/research-synthesis` skill of Anthropic's Design plugin uses as its output template.